**`resources`**

`resources` is a read-only Attributes List in the `anthropic_beta_deployment` data source of the Anthropic Terraform provider. It holds the resources attached to sessions created from the deployment, a deployment being a configured instance of an agent. There are three variants: `file`, `github_repository` and `memory_store`. The list echoes the input minus write-only credentials.

```text
resources  (Attributes List, read-only)
  file
  github_repository
  memory_store
```